Claude Marketplace is described by Anthropic as the place "where teams find partner tools and services to get more from Claude." Its listings come from partner companies and take the form of agents and products. As of a Claude changelog entry dated November 4, 2026, those listings included offerings for security, developer infrastructure, creative, and productivity work, and numbered over 25.